**My skill's setup script errors out if the resource already exists. I figured that's fine, since the agent only runs each step once. Am I wrong?**

You are, because agents may retry commands. A script bundled in an Agent Skill's `scripts/` directory should be idempotent, meaning that running it again with the same input is safe and leaves things in the same state as running it once.

For a step that creates something, "create if not exists" is safer than "create and fail on duplicate." With your current design, a retry after the resource has been created fails on the duplicate. Change the script so that it creates the resource only when it is missing, and a repeated call no longer produces that failure.